A developer advocate, Lucía, is writing a talk on how newcomers get lost in open-source communities and wants a documented example from the Model Context Protocol (MCP) project.

SEP-2149, "MCP Group Governance and Charter Template" (created 2025-01-15, Final, preserved as a historical record), supplies three. The first was participation confusion: people were unsure who should join groups, which levels of involvement existed, and how to get more involved. The second was scope creep: lacking explicit boundaries, groups could drift into areas owned by other groups or beyond their mandate. The third was a blurry line between Working Groups, which produce deliverables, and Interest Groups, which host discussion; this produced mismatched expectations about outputs and commitment. Lucía can also describe the remedy SEP-2149 chose: consistent processes across all groups, plus a charter in which each group explicitly defines its scope and boundaries.